**The final multivariate test**

The closing experiment in the Claude Cookbook's Claude API latency guide (November 2, 2026) crossed two loop options, prefetch and bigger pages, each on or off, with eight model settings. Those settings were Haiku 5.5 at medium and high effort, Sonnet 5.5 at every effort, and Opus 5.5 with fast mode at every effort. Four loop variants times eight model settings gave 32 settings, each run on all 154 tasks for three rounds. Haiku 5.5 at low effort was excluded: at 90.4% accuracy it sat too far below the 95% bar for a loop change to close the gap.